A stargazing product has three pieces: an iPhone app that explains constellations, a small rented server with no identity provider, and a script meant to manage the company's organization on Claude Platform. The developer cannot tell which credential goes where.

Neither of the first two Claude API authentication routes applies. CLI sign-in with `ant auth login` is for a developer's own computer, and Workload Identity Federation is for CI or a server with an identity provider. Code that runs anywhere else uses other methods. App Attest is one, meant for an iOS or macOS app, so it fits the iPhone app. A Developer API key is another, and it is an option for the rented server.

The management script is a separate case. Managing an organization through the Admin API or the Compliance API uses Admin API keys and tokens.